**Q: I've sat through plenty of trainings that were all theory. Do I actually produce anything in "AI Fluency for pK–12 educators"?**

You do. In this Claude Academy course, you draft personal ethical commitments and an AI value document, both grounded in your own values. The final part, "Putting it all together," has you run a complete end-to-end 4D workflow on a real task from your own work. That means bringing together all four dimensions of the 4D Framework: Delegation, Description, Discernment and Diligence. After that you plan your next steps and earn your completion badge.